The Claude Console setting that turns off the MCP connector is controlled by an organization admin and is not available on Amazon Bedrock. The connector links Claude Managed Agents (beta) to Model Context Protocol (MCP) servers. While it is off, three operations fail: creating a session whose agent has MCP servers, updating a session to add an MCP server, and validating an MCP OAuth credential held in a vault, the registered collection of credentials.